**Applying a Markdown agent that sits outside `agents/`**

Say `summarizer.md` lives at the repository root with no `type` field. Running `ant apply .` passes over it, just as it passes over READMEs and CI configuration, because no kind rule matches. Giving the path explicitly gets it applied as a Claude API agent:

```bash
ant apply summarizer.md
```

That fallback exists for Markdown only. An unmatched YAML or JSON file named this way causes an error. The behavior is part of kind inference in `ant apply`, `ant` CLI 1.30.0 or later.